An organization that already sits under one Claude parent organization, with separate verified domains and single sign-on (SSO), can't be invited to merge into a different parent. Support can free it on request, but the organization loses its current domain verification along with its SSO and SCIM provisioning configuration in the process, so whoever asks should first confirm that its admins know. The request to make to support is to have the organization detached.